**Which platforms have context editing? I need the list before choosing where to deploy.**

Context editing, the Claude feature that clears tool results or thinking blocks from a growing conversation, is offered on the Claude API and several cloud platforms. On AWS, it is available on Amazon Bedrock, on Amazon Bedrock (bedrock-runtime), and on Claude Platform on AWS. On Google Cloud, it is available for Claude Models on Google Cloud in both the Anthropic managed and the Google managed forms. Microsoft Foundry has it as well. Its status is beta on every one of these platforms, and its beta header is `context-management-2025-06-27`.